**Two complaints about our Claude agent: individual steps feel shallow, and whole runs sprawl. One setting or two?**

Two, and they complement each other. The effort parameter controls how thoroughly Claude reasons about each individual step, so it addresses the shallow steps. A task budget caps the total work Claude can do across an agentic loop, counting thinking, tool calls, tool results and output, so it addresses the sprawl. On the Claude API both go in `output_config`:

```python
output_config={
    "effort": "high",
    "task_budget": {"type": "tokens", "total": 64000},
}
```

Task budgets are in beta, so include the `task-budgets-2026-03-13` header and use a supported model such as `claude-opus-5-6`. The budget is advisory: the model paces itself against a countdown of remaining tokens.